**Keep what the company login hands back**

Tomás builds a desktop research tool for a consultancy's analysts. It has its own username and password screen, and the analysts ask why they can't sign in with the work account they already use for email.

The tool is a Model Context Protocol (MCP) client, so the MCP Enterprise-Managed Authorization extension applies. A client that implements it must support single sign-on (SSO): users authenticate to the client through the enterprise identity provider (IdP).

Tomás must also keep the result of that login. The IdP issues an Identity Assertion, which is either an OpenID ID Token or a SAML assertion, and the client has to save it for later use. The saved assertion is what the client presents when it asks the IdP for an ID-JAG (Identity Assertion JWT Authorization Grant), the token it then trades for an MCP access token.